A chess club's commentary bot began as a simple script and now narrates several live games at once with asyncio. Its author switched from `Anthropic` to `AsyncAnthropic` and plans to reuse the plain `def` function that logs every Claude request.

That function is middleware, code that the Anthropic Python SDK runs around each request, and the synchronous version cannot be carried over. `AsyncAnthropic` accepts only async middleware. The rewrite has three parts. Declare the function with `async def`. Put `await` in front of `call_next(request)`, the call that forwards the request to the next handler. Swap the type hints: `AsyncCallNext` replaces `CallNext`, and `AsyncAPIResponse` replaces `APIResponse`.

```python
async def logging_middleware(request: APIRequest, call_next: AsyncCallNext) -> AsyncAPIResponse:
    print(f"-> {request.method} {request.url}")
    response = await call_next(request)
    return response


client = AsyncAnthropic(middleware=[logging_middleware])
```